**Document dispositions in the internal-investigation skill**

The internal-investigation skill of Anthropic's claude-for-legal employment-legal plugin assigns a disposition to every document it reviews, and there are two. `surfaced` means the document meets one or more of the skill's pull criteria (its tests for potential significance) and is added to the investigation log as a log entry. `reviewed-nothing-significant` means the document was reviewed and meets none of them; it is recorded in `documents-reviewed.yaml` with a one-line description only.